When captured request bodies show no edit yet the Claude API treats the conversation's prefix as changed, the betas enabled on each request are worth comparing. Headers in general are not part of what preserved thinking's prefix check compares when it validates replayed thinking blocks, so most header differences can be dismissed. The exception is a beta that causes the API to inject a tool server-side and so alter the tool set; code execution and the web-search fallback are betas of that kind.